Earlier messages between a user and a Claude Agent SDK (Python) agent are all visible to the main agent, but none of them travel along when it delegates. The delegated worker starts in its own isolated context and learns about the job solely from the `prompt` argument it is handed:

```python
Task(subagent_type="researcher", prompt="...")
```

A detail from the conversation reaches the worker only if that prompt includes it. This limit applies to sub-agents, the workers that the main agent invokes with the `Task` tool.